**Token counting URL for Google Cloud (Anthropic managed)**

Google Cloud (Anthropic managed) serves the Claude Token Count API, which counts a Message's input tokens without creating it, from the host `claude.googleapis.com`. The call is a POST request to this address:

```
https://claude.googleapis.com/v1/projects/$ANTHROPIC_GOOGLE_CLOUD_PROJECT/locations/global/workspaces/$ANTHROPIC_GOOGLE_CLOUD_WORKSPACE_ID/invoke/v1/messages/count_tokens
```

Two values are filled into the path itself. The Google Cloud project follows `projects/`, and the workspace ID follows `workspaces/`. After the workspace comes `invoke`, then the standard token-counting path `/v1/messages/count_tokens`.